**Extending a basic Zoom App**

Seamless re-authorization, immersive experiences and Marketplace approval are the three goals proposed for a developer who has a basic Zoom App running. Each is paired with an action: In-Client OAuth is added for re-authorization, the Layers API is added for immersive experiences, and security headers are reviewed for approval. These suggestions end the Hello World Zoom App quick start, part of the Zoom plugin's zoom-apps-sdk skill in the anthropics/knowledge-work-plugins repository.